**Q: Impel's record for business reviews in one week?**

Close to 1,000. Anthropic's customer story about Impel, a builder of vertical AI solutions for automotive dealers and OEMs, says the account team delivered close to 1,000 monthly business reviews in a single week, which was a company record. Claude-drafted briefs helped the team reach that number. Claude drafts each brief straight from Snowflake and surfaces the moments worth spotlighting, so an account team builds a review in about 30 minutes. The same task took 3 to 4 hours per review when account reps assembled each one by hand.